A cached `allowedProviders` list from server-managed settings doesn't always cause an immediate refusal in Claude Code. If the session's provider isn't on the cached list, Claude Code can wait for the fresh settings fetch that it runs at startup and check the provider again before refusing. When that fetch fails, the session is refused.